A junior developer inherits a spreadsheet-cleanup agent that calls `claude-opus-4-8`. Among the request settings sits a dated string that nobody documented: `message-threads-2026-08-12`. He assumes it is a leftover and plans to delete it.

That string is a beta header. On Claude Platform, beta headers give access to experimental features and new model capabilities before they become part of the standard API.

This particular header is the one required for message threads, a beta feature of the Messages API. A thread keeps the conversation on the server for a short time, which lets the agent send just the new messages and the previous response `id` on each turn.

He can tell whether the header is in use by searching the request bodies for the parameter it enables:

```json
"thread": {"type": "create"}
```

If requests to `/v1/messages` include `thread`, the header has to stay.